**The Zoom Contact Center iOS patterns: objects and names**

Anthropic's knowledge-work-plugins repository on GitHub holds a partner-built Zoom plugin, a Claude plugin for planning, building and debugging Zoom integrations. Under its contact-center skill sits an example file titled "iOS Service Patterns", at `partner-built/zoom-plugin/skills/contact-center/ios/examples/service-patterns.md`. It gives Swift code for the Zoom Contact Center iOS SDK in five parts: context setup, chat, video, scheduled callback and video rejoin.

Three kinds of object carry the setup and channel patterns. The first is the context, a `ZoomCCContext` that holds a cache folder, a user name and a domain type. The example points `cacheFolder` at the app's documents directory, uses `.US01` for `domainType`, and hands the finished object to the SDK's shared instance:

```swift
let context = ZoomCCContext()
context.cacheFolder = NSSearchPathForDirectoriesInDomains(.documentDirectory, .userDomainMask, true).first!
context.userName = userName
context.domainType = .US01
ZoomCCInterface.sharedInstance().context = context
```

The second is the item, a `ZoomCCItem` that describes one channel. Its `sdkType` is set to `.chat`, `.video` or `.scheduledCallback`. A chat or video item carries an `entryId`, whereas a scheduled callback item carries an `apiKey` in its place.

The third is the service, which comes from the same `ZoomCCInterface.sharedInstance()` singleton that received the context. Each channel has its own accessor and its own delegate property: `chatService()` pairs with `chatDelegate`, `videoService()` with `videoDelegate`, and `scheduledCallbackService()` with `scheduledCallbackDelegate`. In all three patterns the delegate is set to `self`.